An energy-monitoring product has moved its Java code to the Claude API's beta message classes, so downstream methods now expect a `BetaMessage`. The developer still shows Claude's usage tips as they arrive and needs the assembled reply afterward, but the existing helper produces a plain `Message`.

The Anthropic Java SDK includes `BetaMessageAccumulator` for this purpose. It accumulates a `BetaMessage` object from a stream and is used in the same manner as `MessageAccumulator`, whose pattern looks like this:

```java
MessageAccumulator messageAccumulator = MessageAccumulator.create();

try (StreamResponse<RawMessageStreamEvent> streamResponse =
         client.messages().createStreaming(params)) {
    streamResponse.stream()
        .peek(messageAccumulator::accumulate)
        .forEach(event -> System.out.println(event));
}

Message message = messageAccumulator.message();
```

The beta version follows the same three steps: create the accumulator, pass it each event as the stream is processed, and read the result after the stream ends. Choose `MessageAccumulator` when a `Message` is wanted and `BetaMessageAccumulator` when a `BetaMessage` is wanted.